Picture a machine where someone has just signed in to the Claude API with an `admin` profile through the `ant` CLI, and `ant profile list` shows no other profile. The login made `admin` active, and there is nothing to switch to. In this situation only, the fix is to clear out all stored profiles and credentials so that the privileged one can't stay active. The command is `env -u ANTHROPIC_BASE_URL ant auth logout --all`, and because it removes everything, it should not be used when a second profile could be activated.